**The `"organization"` target in Python**

Passing `"organization"` as the first argument of `installation_settings.update` in the Anthropic Python SDK sets a plugin's organization-wide installation setting through the Plugins API (Claude Enterprise only).

```python
import anthropic

client = anthropic.Anthropic()

setting = client.organization.plugins.installation_settings.update(
    "organization",
    plugin_id="plugin_01Hq3vX8kZcN2mB7pR4tY9wL",
    installation_preference="required",
)

print(f"plugin_id: {setting.plugin_id}")
print(f"installation_preference: {setting.installation_preference}")
```

The returned setting carries `plugin_id` and `installation_preference`. From this call on, the plugin no longer inherits its marketplace's default. It goes back to that default if the organization-wide setting is removed later.